**Q: Claude built my vendor comparison and it's great, but my CFO wants a written recommendation. Do I have to write that up myself?**

You don't. Continue the same conversation and ask Claude for a decision memo, a document that recommends one vendor and explains the trade-offs. Claude synthesizes the comparison data into something you can share with your CFO or team. A prompt like this one covers the ground:

```
Write a memo recommending which vendor we should choose. Include the cost comparison, why this vendor fits our needs better than the alternatives, what we're giving up by not choosing the others, and what we need to negotiate before signing. Make it professionally formatted and include visual elements like tables or charts, if needed.
```